**Q: Big Excel reports from .NET, and memory is tight. Which skill in the DevExpress Office & PDF File API plugin?**

Use devexpress-office-file-api-excel-export. This skill is for building .NET applications with the DevExpress Excel Export Library, which the plugin's Claude marketplace listing describes as providing streaming generation of Excel files with a low memory footprint. Generating large Excel reports and writing rows sequentially are two of the tasks the listing gives as reasons to use it, so your case matches its description. Excel Export is named as its own area in the plugin's coverage, separately from Spreadsheet.